**Annotated script: a small Bash wrapper for Claude Compliance API reads**

The function below, written in Bash with cURL, builds its `GET` requests to the Compliance API in one place. It applies to organizations that authenticate with a key. Claude Platform on AWS and Claude Models on Google Cloud (Anthropic managed) organizations use their platform's credentials and base URL instead.

```bash
compliance_get() {
  curl --fail-with-body -sS \
    "https://api.anthropic.com/v1/compliance/$1" \
    -H "x-api-key: $ANTHROPIC_COMPLIANCE_ACCESS_KEY" \
    -H "anthropic-version: 2026-10-21"
}

compliance_get "activities?limit=1"
```

**The `x-api-key` line.** A key can be created once the Compliance API has been enabled for the organization. It is either a Compliance Access Key with scoped permissions or an Admin API key. The call shown reads the Activity Feed, the organization's list of activity events. Both types support retrieving, filtering, and paginating that feed, given the `read:compliance_activities` scope.

**The `anthropic-version` line.** The header belongs on every request and must name an available API version; `2026-10-21` is one. Because it sits inside the function, no caller can forget it, and the same code works whichever endpoint it reaches.

**What happens when that line is wrong.** There are two separate failure patterns:

| State of the header | Result |
| --- | --- |
| Sent, but empty or naming an unavailable version | 400 `invalid_request_error` from every endpoint |
| Not sent | 400 `invalid_request_error` from some endpoints; the others process the request as version `2023-06-01` |

The second row is harder to notice. A script that drops the header may succeed against one path under version `2023-06-01` and then receive a 400 on the next path it calls.

**The last line.** A successful response is a JSON object with `data`, `has_more`, `first_id`, and `last_id`.